**On-call runbook: pausing a deployment and checking its runs**

This runbook is for teams on Claude Models on Google Cloud (Anthropic managed), where Google Cloud IAM checks one permission per route and returns HTTP 403 when the caller lacks it. Some routes might not be available to your organization.

Before the shift starts, confirm your role on the Google Cloud project. Deployments have eight permissions. `roles/claude.viewer` holds two of them, `deployments.get` and `deployments.list`. The other six (`deployments.create`, `deployments.update`, `deployments.archive`, `deployments.run`, `deployments.pause` and `deployments.unpause`) come with `roles/claude.user` or `roles/claude.admin`. Steps 1 and 2 work for a Viewer, and steps 3 to 5 don't.

1. Find the deployment with `GET /v1/deployments`. This is the one route that `deployments.list` authorizes.
2. Inspect it with `GET /v1/deployments/{deployment_id}`, then read the runs with `GET /v1/deployment_runs` and `GET /v1/deployment_runs/{deployment_run_id}`. All three calls check `deployments.get`, including the one that returns the collection of runs.
3. Pause it with `POST /v1/deployments/{deployment_id}/pause`, which checks `deployments.pause`.
4. After the problem is fixed, call `POST /v1/deployments/{deployment_id}/unpause`, which checks `deployments.unpause`.
5. To run the deployment, call `POST /v1/deployments/{deployment_id}/run`, which checks `deployments.run`.

When step 3, 4 or 5 fails with a 403 error, look for the permission named in that step. `deployments.update` plays no part in those calls, because it authorizes only `POST /v1/deployments/{deployment_id}`. A 403 on the runs in step 2 points to `deployments.get`, not `deployments.list`.